**How big is the context difference really? Suppose finance asks which of 20 staff went over budget.**

Large. With traditional tool use on the Claude API, checking budget compliance for 20 employees takes 20 separate model round trips, and thousands of expense line items get pulled into the context on the way.

Programmatic tool calling, where Claude invokes your tools from code in a code execution container, handles it with one script. That script performs all 20 lookups, filters the results, and returns only the employees who exceeded their limits. What Claude has to reason over drops from hundreds of kilobytes to a few lines. The code execution tool must be `code_execution_20260120` or later.